"How does this morning's summary know what happened last Tuesday?" a plant manager asks, having heard that each scheduled run begins with no memory.

He heard correctly, and the gap is why the claude-for-manufacturing plugin has the pulse day record. The morning plant pulse used to compare against "the prior report," a page it had no way to read back. A scheduled run starts in a fresh session and remembers nothing, so the history has to be stored somewhere the run can reach.

The pulse day record is that history. It lives in the Operations Command Center dashboard's own database as one row per site per production day. The run that computed a day's figures writes that row, and every later run reads the rows to draw the trend. Last Tuesday's numbers come from the row stored for that site and day.